**Q: The ai-governance-legal matter-workspace skill must keep a hidden state file that tracks the current matter, right? I'd like to find it.**

There is no separate state file. In this skill from Anthropic's claude-for-legal repository, the single source of truth is the `Active matter:` line under `## Matter workspaces` in the practice-level CLAUDE.md, found at `~/.claude/plugins/config/claude-for-legal/ai-governance-legal/CLAUDE.md`. Running `switch <slug>` edits that line so it names the chosen matter by its slug. Running `none` detaches from any matter by setting the line to a fixed value:

```
Active matter: none — practice-level context only
```

Reading that one line is enough to learn which client or engagement the plugin treats as active.